**Briefing for attorneys: the brief a non-lawyer may bring from `/written-consent`**

*Background.* Anthropic's claude-for-legal repository includes a corporate-legal plugin with a `/written-consent` skill. The skill drafts unanimous written consents, the instrument by which all members of a board or committee adopt resolutions in lieu of a meeting. When a non-lawyer user says that no attorney has reviewed the consent, the skill gives them a brief to carry to one.

*Contents.* The brief has five parts. It opens with the action itself, the resolution. Next come the findings of the analysis, covering state-law notice, the signature threshold and any flagged conflicts. The third part gathers open questions marked for attorney verification. The last two set out what could go wrong and what to ask the attorney.

*Risks named.* The list reads: "invalid consent, breach of fiduciary duty, signature defect, conflict not properly handled".

*Questions to expect.* The user is prompted to ask whether a written consent is the right vehicle, whether there are missing recitals (the WHEREAS statements that give the background to a resolution), and whether the charter or bylaws permit consent for this particular action.

*What remains with you.* Although the brief names fiduciary breach and mishandled conflicts as risks, the skill does not advise on director fiduciary duties or on how to resolve a conflict of interest. It flags conflicts, and the attorney handles them. The skill also leaves undecided whether the action legally requires board approval in the first place, a judgment that it assigns to the attorney.